An advisor at a small practice wants to see how a retired couple's holdings line up against a model portfolio, but her firm has never linked its model provider to Claude Cowork. She runs the portfolio-rebalance-review skill from Anthropic's Claude for Financial Advisors plugin and wonders which model Claude will score against.

Step 3 of the skill, Model-Portfolio Mapping, sets an order of sources. When BlackRock Advisor Center is connected, the skill tells Claude to take both the model lineup and the chosen model's holdings from it. When it isn't connected, as here, Claude is to work from a model definition the advisor supplies. If she supplies none, Claude is told to say so and skip the mapping rather than score the holdings against an assumed model. To get a mapping table, she can either give Claude her firm's model definition or connect Advisor Center.